**Interview question with a model answer: varying parameters mid-conversation**

*Question.* Your agent calls Claude Opus 5.6 through the Claude API and returns thinking blocks on every turn. A teammate wants to lower `effort` for easy turns, raise `max_tokens` for long ones, and change `thinking.display`. Another fears 400 errors. Who is right, and how would you confirm it?

*Model answer.* Claude Opus 5.6 has preserved thinking, so the API runs a prefix check: it verifies that the content before each thinking block is what was there when Claude produced the block. That content is `system`, `tools`, and the messages, and nothing else. All three proposed changes are outside it, so earlier thinking still passes. A new `tool_choice`, `metadata`, or `model` value doesn't fail this check either.

Parameters are one of four exempt kinds of difference. The others are JSON formatting or key order, `cache_control` markers, and a tool with `defer_loading: true` that nothing has yet referred to.

The risk lies in side effects. If "easy mode" also swaps the system prompt or trims the tool list, the prefix has changed.

To confirm, send the beta header `thinking-binding-controls-2026-08-01` and set `thinking.block_binding.prefix_mismatch_behavior` to `"error"` on every request, with thinking on. Any failure then comes back as a 400 error identifying the first invalid block. Left out or `null`, the setting hands the outcome to the model: Claude Opus 5.6 returns the 400 error outside the Message Batches API, while Claude Opus 5.5 might return no error.

*What graders look for.* The candidate names the three compared fields and spots the side effects.